**I thought the 30-day retention rule was a Claude API thing. We reach Claude Opus 5.6 through a cloud provider, so can we skip it?**

You can't skip it. Claude Opus 5.6's 30-day data retention requirement also applies on cloud platforms, and you might need to turn data retention on there.

Google Cloud has a specific symptom. On Claude Models on Google Cloud (Google managed), requests to Claude Opus 5.6 return a 403 error until you turn on data sharing. Projects approved to use the model with zero data retention (ZDR) are exempt from that step. The status code differs from the Claude API, where a request that doesn't meet the requirement returns a 400 error.